Hamid, an analyst at a furniture wholesaler, is tired of pointing to the same sales file every time he asks a new question about it. He has also been caught before by an export where days and months were swapped.

The `data-source` skill in the Zebra BI plugin for Claude addresses both annoyances. It resolves a dataset once and remembers it. The dataset can be a local CSV or Excel file, an Excel file in SharePoint/OneDrive, or a Power BI semantic model reached through a Power BI/Fabric MCP. The skill also profiles the dataset, including its encoding and its date order. Hamid's export is a local CSV file, which is one of the supported kinds, so the skill can resolve it once, profile it and remember it.